**Claude Code wrap-up allowance**

The Claude Code wrap-up allowance is a small, capped amount of extra usage. If the five-hour session limit is reached while Claude Code is partway through a response, it may keep working briefly to finish the step in progress instead of stopping mid-step. During this time it displays "Usage limit reached · wrapping up". The usage counts toward the weekly limit, and the allowance covers only a response already in progress, not a new message sent after reaching the limit. It is rolling out gradually, so it may not be available on a given account yet.